**Where an admin sets up PagerDuty access for Claude**

With a PagerDuty API key in hand, an admin who wants Claude Tag to read incidents needs to enter it somewhere. The place is https://claude.ai/admin-settings/claude-tag?access=connectors, reached through **Organization settings**, then **Claude Tag**, then **Claude's connectors**. Clicking **Add** and choosing **PagerDuty** leads to the connect form, and clicking **Connect** saves the connector. If this is the first PagerDuty credential added there, saving enables it in all workspaces and channels.